**We've got rate limits, odd port numbers and text-message codes for login. Layers like that still slow attackers down enough, don't they?**

Anthropic considers them much weaker now. Under the heading "Design for breach," its guidance "Preparing your security program for AI-accelerated offense" assumes that attackers will try to get a foothold somewhere, so the job is to limit what they can reach from it. Rate limits, non-standard ports, SMS-based multi-factor authentication (MFA) and extra pivot hops get their value from friction: they make an attack tedious without forming a hard barrier. They are much less effective against an adversary that can grind through tedious steps. Anthropic favors controls that hold even against unlimited patience: hardware-bound credentials, expiring tokens, and network paths that do not exist at all.